Code that assumes a stream never exceeds `max_tokens` can be wrong when the Claude API switches models after a refusal, because the cap applies to each attempt separately. That separation runs through the whole feature. No attempt inherits from an earlier one; each takes the original request and adds its own entry. The conversation in `messages`, the `system` prompt, `tools`, `tool_choice` and other fields stay as sent, with the same `service_tier` every time. The feature is server-side fallback, in beta, configured through the `fallbacks` field.